# Questions and answers: watching and pausing a Claude Tag session

**Which session handles my message?**
Claude Tag, which is Claude working in Slack channels, uses the channel's own session to pick up a tag posted at the channel's top level. Work that needs tools, investigation, or a longer back-and-forth moves to a working session in a thread beneath the message, and that thread stays tied to its own session afterward.

**How do I know Claude saw the request?**
A working indicator shows up at the bottom of the thread once Claude has picked the message up. In a DM the indicator reads "is thinking…". In a channel thread it includes a **Stop** button.

**Can I ask for a status update without stopping the work?**
Yes. Post a reply in the same thread. Something as brief as "how's it going?" works, since new replies are read while the task is running.

**What does Stop actually do?**
In a channel thread, selecting **Stop** on the working indicator makes Claude break off partway through its reply. The session is kept, so the context built up in the thread is not lost. Claude then posts a line that names the person who stopped it.

**How do I get Claude moving again after a stop?**
Mention `@Claude` in that thread. The mention can ask it to pick up again or give it a different instruction.

**Can I stop Claude the same way in a DM?**
No. The **Stop** button is not available in a DM.